**How many web searches should I allow Claude per question?**

*Hi all! I want a ceiling on how often Claude searches through the Messages API, but I have no feel for a sensible number. Also, if a search fails, is it a free retry?*

The ceiling is the `max_uses` parameter on the web search tool, and it limits the number of searches in a single turn. For sizing, a question about one fact typically takes 1–3 searches. Research that compares options or covers several entities can take 10 or more. A failed search is not a free retry: it counts against the limit. Keep that in mind when choosing a low number.

```json
{"type": "web_search_20250305", "name": "web_search", "max_uses": 5}
```